**Decision guide: `type`, `key`, `hold_key` or `wait`**

The browser toolset of the Claude Messages API has three keyboard actions and one action that only pauses. The choice among them depends on what the page should receive.

**When the goal is to enter text as written,** use `type`. Its input, `BrowserTypeInput`, carries a `text` string, and that string is typed literally at the current focus.

**When the goal is a named key, a shortcut or a series of presses,** use `key`. A key chord is a key combined with modifiers, written with "+" between the parts, for example "ctrl+a" or "cmd+shift+p". A space means "press these one after another", so "Backspace Backspace Delete" is three presses in sequence. The action supports common key names, among them "Return", "Tab", "Escape" and "BackSpace".

**When a key has to stay down for a while,** use `hold_key`. It presses a key or chord, keeps it held for a duration and then releases it. No new notation is needed, because it shares its key names and its "+" chord syntax with `key`.

**When nothing should be pressed and time should pass,** use `wait`. The input, `BrowserWaitInput`, has a `duration` number counted in seconds. The lowest value is 0 and the highest is 30.

Both `hold_key` and `wait` involve a span of time, but `hold_key` keeps a key pressed during it while `wait` is only a pause. `type` and `key` differ in how they read their strings: `type` treats its text as literal, while `key` treats "+" and spaces as instructions.